Startup instructions for a fresh context window tell Claude exactly how to begin when it resumes a long agent task in a brand new window instead of a compacted one. Anthropic advises being prescriptive here and offers three example instructions:

```text
Call pwd; you can only read and write files in this directory.
Review progress.txt, tests.json, and the git logs.
Manually run through a fundamental integration test before moving on to implementing new features.
```

`progress.txt` holds progress notes, and `tests.json` tracks tests.